**Confirming that Claude sees only the replacement text**

Seeing `deploy token: REDACTED` in Claude's reply instead of `deploy token: abc123` is the sign that redaction worked. To produce that check in Claude Code, save the value in a file such as `notes.txt`, open a session with the experimental Code Mode feature on, and have Claude read the file and quote it back. Enter the path as plain text, with no `@` in front. This procedure exercises the `PostToolUse` hook that matches `REPL`, the tool that runs Claude's JavaScript.